**Decision guide: which Java SDK mechanism fits the gap?**

The Anthropic Java SDK is typed around the documented Claude API, yet it also has ways to reach parts of the API that are undocumented, not yet supported or in beta, plus a way to observe traffic. Match the need to the mechanism.

| What you need | What to use |
|---|---|
| Send an undocumented header | `putAdditionalHeader` |
| Send an undocumented query parameter | `putAdditionalQueryParam` |
| Send an undocumented property in the request body | `putAdditionalBodyProperty` |
| Read an undocumented property from a response | `_additionalProperties()` |
| Try a beta feature | `client.beta()` for most, with `.addBeta()` |
| See requests in an observability platform | A registered OpenTelemetry tracer provider |

**Undocumented request parameters.** Choose among the three `putAdditional` methods by where the value travels: header, query string or body.

**Undocumented response data.** When the information you want comes back from the API but is not among the documented properties, `_additionalProperties()` gives access to it.

**Betas.** A beta feature is one made available before general release, for testing and early feedback. Most are called through the client's `beta()` method, and you enable a specific one by adding its beta header with `.addBeta()` while building the message parameters. For these features, start with the beta path, which exists for this purpose.

**Tracing.** If the question is what the SDK is sending, register an OpenTelemetry tracer provider in your application. With a provider registered, the SDK produces one span for every request it sends, and you can forward those spans to your observability platform. The registration is the condition for this behavior, so confirm it first when setting up tracing.